Before picking a Claude model for a museum tour guide app, a small studio lists its worry: visitors ask many short follow-ups, and the team wants cached conversation history to keep paying off while Claude reasons before answering.

The thing to check is whether the model strips earlier thinking. Claude Haiku 4.5 does. So do Claude Sonnet 4.5, Claude Opus 4.1, Claude Opus 4, and Claude Sonnet 4, on platforms that still serve them. With any of these five, each visitor question, being a user message that isn't a tool result, removes the previous thinking blocks, and the prompt cache misses from the first of them.

Models such as Claude Haiku 5.5 and Claude Sonnet 4.6 keep thinking from all earlier turns by default, which allows cache hits across a conversation but uses more of the context window. Thinking block clearing changes the default in either direction.